The Chief Transformation Officer role at Canto, a digital asset management software company, was given to its Chief People Officer. She is accountable for working with the functional leaders to move to an agentic operating model, aligning people, process and technology. CEO Wain Kellum explained the choice in Anthropic's customer story on Canto's use of Claude: he regards the shift as primarily a people transformation.